A superscript ¹, ² or ³ on a slide points the reader to a note, and that note has to exist in the footnote. Matching each such marker to a Notes entry is mandatory under the pitch-deck skill, found in the Pitch Agent plugin of Anthropic's anthropics/financial-services repository. Footnotes on the investment banking decks it populates must also carry every source citation. The skill states the marker rule as: "All superscript numbers (¹, ², ³) in slide body MUST have corresponding Notes entries."